An advisor considering a fund replacement may want to see its impact on risk and cost, set a client portfolio beside a model portfolio, or find a model portfolio suited to a moderate-risk income client. All three requests appear as suggested prompts for a Claude connector that compares investment alternatives, evaluates potential changes, browses model portfolios, and constructs proposed allocations. It is listed on claude.com as BlackRock Advisor Center.